**Four questions Go developers ask about hand-written Claude tool loops**

These answers apply to loops that call `client.Messages.New` from the Claude Go SDK (`github.com/anthropics/anthropic-sdk-go/v2`) and run tools in application code.

*Can my `anthropic.ToolParam` go straight into `Tools`?*

No. The `Tools` field of `anthropic.MessageNewParams` takes union values, so wrap a pointer to the tool definition:

```go
tools := []anthropic.ToolUnionParam{{OfTool: &addTool}}
```

Here `addTool` is the `ToolParam` that you defined.

*Does the SDK hand me the tool's arguments already decoded?*

It does not. `block.Input` has the type `json.RawMessage`. Take the `anthropic.ToolUseBlock` variant of the block, read its raw JSON, and decode it into a struct of your own whose `json` tags match the schema:

```go
var in struct {
    A int `json:"a"`
    B int `json:"b"`
}
if err := json.Unmarshal([]byte(variant.JSON.Input.Raw()), &in); err != nil {
    log.Fatal(err)
}
```

*If the stop reason is `tool_use`, is a tool call guaranteed to be present?*

Almost always, but rarely a response stops with `tool_use` and holds no tool call. The slice of collected results is then empty, and sending it would produce a user message with nothing in it. End the loop instead:

```go
if len(toolResults) == 0 {
    break
}
```

*A response came back with a container. Do I need to do anything about it?*

Yes. From the first response that has a container onward, include that container's ID in every request the loop makes. The rule also covers requests that resume a `pause_turn`, the stop reason returned when a server-side tool reaches its iteration limit.